**Welcome note to a new backend engineer**

Hi Dana,

Here is what to know before your first call to Claude from our AWS account.

We use Claude in Amazon Bedrock, which AWS manages and which serves the Messages API on the `bedrock-mantle` endpoint. You will meet two neighbors with similar names. Claude Platform on AWS is operated by Anthropic and billed through AWS Marketplace. Claude Managed Agents for Amazon Bedrock is where to look if you are asked to run agents on Bedrock.

The one firm prerequisite is an AWS account with Amazon Bedrock model access enabled for whichever Claude models you plan to call. Bedrock sets the criteria separately for each model. All Bedrock customers can get Claude Fable 5.1, Claude Fable 5, Claude Opus 4.8, Claude Sonnet 5, Claude Opus 4.7 and Claude Haiku 4.5. For anything else, open the Amazon Bedrock model access page in the AWS console and read that model's criteria.

Install the AWS CLI if you like managing credentials with it. You can skip it, as it is optional.

Then tell me which authentication path fits what you are building:

- **Bedrock service role with AWS-managed keys.** This is the recommended path, for the most secure, long-lived access.
- **IAM assumed role.** Pick this for access federated through an identity provider, and expect sessions to be capped at 12 hours.
- **Bearer token.** It is the least preferred of the three, meant for software that can't sign requests with AWS credentials.

Marek